To keep zero data retention (ZDR) in place for a customer whose old user profile is about to go away, a platform on Claude Platform needs a new, approved user profile ready and the customer already moved onto it. The reason is that ZDR and Enterprise Frontier Safeguards (EFS) share one eligibility mark, which lives on the profile and disappears with it. Only after the move should the platform send the request to delete the user profile.